Researchers handling complex biological data face many tedious tasks, and one way to automate them is to place AI agents inside the software those researchers already use each day. Anthropic's customer case study describes a company that did this with Claude in Amazon Bedrock: Benchling, the biotech R&D platform where scientists do their data management, experiment documentation, analysis and collaborative work.